**Q: I've built a few search systems. Is the retrieval in the Claude Cookbook's MongoDB RAG tutorial tight enough that every hit is on topic?**

Not always, and the tutorial's own sample run shows it. "How to build a RAG system using Claude and MongoDB" (Claude Cookbook, March 6, 2024, Python) describes its chatbot as a naive RAG system: it embeds the query with VoyageAI, runs a MongoDB `$vectorSearch`, and passes the top five matches to `claude-opus-5-5` as context. For the query "Give me the best tech stock to invest in and tell me why", one of the five results was "3 Millionaire-Maker Hydrogen Stocks to Buy Before the Window Closes", an article about hydrogen stocks and only loosely related. The printed source information is where such matches become visible.